# Troubleshooting: a Compliance API setting doesn't match what members see

The Booleans returned by the Compliance API endpoint `GET /v1/compliance/organizations/{organization_id}/settings` each answer a narrow question. These five are easy to read too broadly.

**A member uses Claude Science although `claude_science_enabled` is false.** That setting covers the standalone Claude Science desktop app. Claude Science in Claude might remain available to members.

**A connector tool made a change without approval although `cowork_mcp_always_allow_enabled` is false.** Check whether a scheduled task ran the tool. The setting, labeled "Allow 'Always allow' for connector tools" for admins, controls whether members can pick "Always allow" for connector tools that can make changes in Cowork, cloud sessions and unified Chat and Cowork. Scheduled tasks can run these tools without approval even when it is false.

**Sensitive text stays in a conversation although `content_redaction_enabled` is true.** The value shows that content redaction applies to the organization, which is not a statement that Claude removes sensitive data from conversations. Admins can't change it directly, since it follows from arrangements with Anthropic such as the HIPAA configuration or organization-wide zero data retention.

**It is unclear whether prompts are inspected although `inference_hooks_enabled` is true.** This Boolean, the "Allow for your organization" switch under "Inference hooks", only says that Inference hooks are allowed. Read `inference_hooks_configuration` to see whether prompts are inspected.

**Someone received Anthropic email although `email_updates_from_anthropic_enabled` is false.** The setting ("Email updates from Anthropic") covers email about new features, tips and offers. Owners and Primary Owners are outside it, and so is other email such as account notices and event invitations. A true value also tells you nothing about a member who chose to unsubscribe.